**Looking up a secret, or swapping it for another**

An on-call engineer named Wen needs two things from her Rust operations tool: a command that shows the secret value belonging to a tunnel, and a command that changes it after someone pasted it into a chat room. That value is the tunnel's token, and the Anthropic Rust SDK has two beta methods for it on `client.beta().tunnels()`.

To see the token, she calls `reveal_token(TunnelRevealTokenParams)`, which sends `POST /v1/tunnels/{tunnel_id}/reveal_token`. To rotate it, she calls `rotate_token(TunnelRotateTokenParams)`, which sends `POST /v1/tunnels/{tunnel_id}/rotate_token`. Both are POST requests, even though revealing sounds like a read. Awaiting either one returns `BetaTunnelToken`, not `BetaTunnel`, so her helper that formats tunnel records takes the wrong type for these results.

```rust
// both calls yield BetaTunnelToken
client.beta().tunnels().reveal_token(reveal_params).await; // TunnelRevealTokenParams
client.beta().tunnels().rotate_token(rotate_params).await; // TunnelRotateTokenParams
```